To learn which query value the Compliance API refused, read the start of the error message, since the parameter name comes first and the broken constraint follows. In `created_at.gte: Input should be a valid datetime or date, invalid character in year`, the date filter could not be parsed. In `activity_types[].0: Input is not one of the permitted values.`, the `0` is the position of the array element holding an unsupported activity type. Claude Platform returns both with status 400 and the type `invalid_request_error`.